A junior analyst has finished a financial model and already plotted revenue split by product and by region. His question is which other pictures of growth, profitability and cash he still owes.

Under the initiating-coverage skill in Anthropic's financial-services repository, his two plots are chart_03 (revenue by product) and chart_04 (revenue by geography). The Financial Performance group in Task 4 requires five more. They are chart_02 Revenue Growth Trajectory, chart_10 Gross Margin Evolution, chart_11 EBITDA Margin Progression, chart_12 Free Cash Flow Trend and chart_14 Scenario Comparison (Bull/Base/Bear). The data comes from the Task 2 financial model: charts 02, 10, 11 and 12 need complete historical and projected financials, while chart 14 needs the finished Bull/Base/Bear scenario analysis.